**Q: I'm logging each message from the tool runner in a loop, and afterwards I want the final message in a variable. What's the clean way to do that in TypeScript?**

Call `done()` on the runner. In the Anthropic TypeScript SDK, `BetaToolRunner.done()` waits for the conversation to complete and returns the final message. The pattern is to consume the runner's iterator first and call `done()` after the loop:

```ts
for await (const message of runner) {
  console.log('Message:', message);
}

const finalMessage = await runner.done();
```

`runner` is the `BetaToolRunner` returned by the beta method `anthropic.beta.messages.toolRunner()`. The promise from `done()` rejects if the run fails. If you don't need the loop, use `runUntilDone()`, which unlike `done()` eagerly reads the stream.